`aws sts get-caller-identity` is the command to run when Claude Code, configured for Amazon Bedrock, reports `Could not load credentials from any providers`. It confirms whether your AWS credentials are valid:

```bash
aws sts get-caller-identity
```

That error most likely means the AWS CLI is not authenticated in the current shell, so run the check in the shell where Claude Code showed the message.